**Q: I assumed Anthropic's May 2026 computer use guide only covers Opus models. Is that right?**

No, it covers more than Opus. The recommendations in "Best practices for computer and browser use with Claude", published May 13, 2026, apply to the Claude 4.6 family and to Claude Opus 4.7 unless otherwise noted. The guide counts Opus 4.6, Sonnet 4.6 and Haiku 4.5 as the 4.6 family. Where guidance differs between that family and Opus 4.7, the article calls out the difference inline. Anthropic also qualifies its findings: they are based on internal experimentation and may be updated as new models and techniques emerge.